**One mechanism per tool for mid-conversation changes in Ruby**

Each tool should have its additions and removals handled in just one way when using the Anthropic Ruby SDK's beta tool runner. If a tool such as `find_free_slots` is managed with `#add_tools` and `#remove_tools` (`inline-tools-2026-09-15` beta), hand-appended blocks should not be used for it as well, and the reverse also applies. The manual blocks in question are `tool_addition` and `tool_removal`.